The `/claim-chart` skill in Anthropic's claude-for-legal repository reframes a civil element chart when the case reaches a motion for summary judgment (MSJ). For each element it asks whether there is a genuine dispute of material fact. A cell in the `supported` state for the movant, with no contradicting evidence, is treated as summary-judgment ammunition. A cell in the `disputed` state is treated as MSJ-defeating.